Eight ordered steps take a Zoom SDK integration from an old version to a finished upgrade plan. The work begins by scoping the lane, meaning one product and platform, then finding its RSS feed and building a ledger of releases. Next come planning the hops (individual version jumps), extracting each hop's required actions and applying compatibility guards. Every hop is validated before continuing, and the final upgrade package is produced last. This sequence is the SDK Upgrade Workflow in the Zoom plugin of anthropics/knowledge-work-plugins.